Organizing Canva work into folders and commenting on a design are both covered by tools available from Claude. Going by the names, create-folder makes a folder, move-item-to-folder places an item in one, list-folder-items lists a folder's items, and add-comment-thread-to-design adds a comment thread to a design. These four tools come with the Canva connector listed in the Claude marketplace.